**Briefing: drift signals in the Zoom Meeting SDK for macOS**

This briefing covers the parts of the Zoom Meeting SDK for macOS that have been changing between versions, as reported by the macOS Reference Map. That map is a reference file in the Meeting SDK macOS skill of the partner-built Zoom plugin for Claude, which helps plan, build and debug Zoom integrations.

*The signals.* The map names two "drift signals to watch," meaning signs of where the SDK's API has been shifting. One is frequent growth in the `globals*` pages and in the controller interfaces. The other is that surfaces related to AI Companion and smart summary have been added across recent versions.

*How they relate to the API areas.* The map counts four notable surface areas in the SDK. Two of them overlap with the drift signals: the ZoomSDK service/controller interfaces, and the group of AI companion, smart summary and avatar related interfaces. The other two are the raw data helper/delegate interfaces and the meeting, audio, video, share, webinar and breakout modules, and neither drift signal names them.

*How they relate to the entry pages.* The `globals*` group is also one of the map's key entry points into the API reference, alongside `functions*`, `annotated.md`, `classes.md`, `files.md`, `hierarchy.md` and `pages.md`.

*What was captured.* The map's crawl coverage figures are a snapshot. They show `528` pages captured from the API reference and `45` from the docs.